A graduate student in a clinical lab has a freezer of blood plasma samples and needs to know which proteins are in them and in what amounts. Skyline is built for this kind of work. It is open source protein analysis software that helps researchers detect and quantify proteins in things like blood plasma and tissue, work that is vital for biomarker discovery, disease research and drug development. Before relying on it, the student might ask who stands behind the tool and for how long. Skyline has been in active development since 2008, and its principal developer, Brendan MacLean, maintains it at the University of Washington's MacCoss Lab.